A platform engineer named Tomasz changed a running session's settings while the agent was halfway through a long reply. The reply finished under the old settings, and he began to suspect that his change had been lost.

In Claude Managed Agents (beta) on Amazon Bedrock, the session event stream at `GET /anthropic/v1/sessions/{session_id}/events/stream` confirms such changes. When a session update alters at least one field, the stream carries a session updated event, `BetaManagedAgentsBedrockSessionUpdatedEvent`. If Tomasz sees it, something in the configuration did change.

Timing explains the rest of his symptom. The new configuration takes effect from the next turn, so the turn that was already under way was not the place to look for it. To check his change, Tomasz should watch for the updated event and then examine the agent's behavior on the following turn.